A travel-itinerary service wants every log line for a streamed reply tagged with an identifier for that reply. The developer, who calls the Claude API over raw HTTP, has been searching the text fragments for one and finds nothing.

The identifier comes earlier. In the raw Server-Sent Events (SSE) stream, the `message_start` event fires once at the beginning and carries a `message` object with the message metadata, including its id:

```
event: message_start
data: {"type":"message_start","message":{"id":"msg_...","type":"message",...}}
```

The service should parse this event's `data:` line and read `message.id`. Two `type` fields appear here: the outer one names the event (`message_start`), while the inner one describes the object (`message`). Since this event opens the stream, the id is available before any text arrives and can be attached to all later log lines.